A freelance translator keeps two sets of notes in Roam Research, an outliner-based, networked note-taking tool. One holds terminology for her jobs, and the other holds recipes and trip ideas. She wants Claude's help with the terminology only, and she would like to be able to change her mind later.

The Roam Research connector leaves both decisions to her. Each set of notes is a separate graph, and users of the connector choose which graphs to connect and what access level each graph gets. She can therefore connect the terminology graph, set its access level, and leave the recipe graph unconnected. Neither choice is permanent: a user can adjust a graph's access or disconnect the graph at any time, so she can revise the setup when a job ends or her needs change.